**Haiku as subagent: how much quality do I give up?**

Quite a lot, going by Anthropic's defect-search benchmark on Claude Managed Agents, where an orchestrator at `high` effort handed each part of a large Python corpus to a subagent. With Claude Haiku 5.5 subagents, mean F1 and cost per run were 0.677 and $47 under Claude Opus 5.5, 0.687 and $88 under Claude Fable 5.1, and 0.716 and $85 under Claude Fable 5.2.

The same orchestrators with Claude Sonnet 5.5 subagents scored 0.825 to 0.833, for $139 to $172. Haiku 5.5 subagents were thus much cheaper and far less accurate on this task. Each orchestrated Haiku configuration still beat Haiku 5.5 working alone, which scored 0.577 for $25.